After moving her maintenance-ticket agent to a Claude model with lower token prices, a property-management developer expected the monthly bill to drop sharply. It barely moved. The agent now misroutes more tickets, and each one has to be run again.

Token price was the wrong yardstick. On Claude Platform, compare models on cost per completed task, because failed attempts are billed as well as successful ones. A model with higher per-token prices can also finish a task with less work, and that can offset much of its premium.

To make the comparison, she runs the same sample of her own tickets through each candidate model, totals everything billed, failed attempts and retries included, and divides by the number of tickets resolved correctly. That figure, set beside each model's success rate, is what she compares.